Two hours separate the start and expiry values of the Meeting SDK signature that the partner-built Zoom plugin in anthropics/knowledge-work-plugins generates in its Pattern 3 example, and the start is placed 30 seconds before the current Unix time. The backdated value is `iat`, and adding `60 * 60 * 2` seconds to it gives `exp`. A third field holds an identical copy of `exp` under the name `tokenExp`.

```javascript
const iat = Math.floor(Date.now() / 1000) - 30;
const exp = iat + 60 * 60 * 2; // 2 hours
// in the payload: iat, exp, tokenExp: exp
```